**Argo CD manages our MCP tunnel, so we never call `helm upgrade`. What's our version of forcing setup for a new CA?**

A single full sync does it. When you replace a certificate authority (CA) and key that you supplied to a Claude Enterprise MCP tunnel, Helm users run setup by upgrading with `--set setup.force=true`. With Argo CD, set `setup.skip: false`, run one full sync, and then return the value to `true`.

The preparation follows the Helm steps. Before syncing, create the new CA's Secret under a new name in each cluster, record the old name found in `certificates.caSecret`, and point that value at the new Secret. Issuing the certificate this way puts it in service.